Refusing a workflow agent became possible for a Claude Code mod once such agents, along with their run and index, reached the `agent.spawn` hook. Caching a request up to a chosen text block is done by putting `cache: true` on a block of `prompt` or `system` in `$.model.complete`. Adding custom rows to the autocomplete list of the prompt box goes through the `prompt.autocomplete` event. All three arrived in Claude Code 2.1.292.